Marek looks after dependency upgrades for a logistics company's backend. An automated pull request proposes moving the Anthropic Java SDK (anthropic-sdk-java) from 2.75.0 to 3.0.0, and he usually merges such bumps without reading them. The jump in the major version makes him stop and ask what changed.

This one deserves a review. Version 3.0.0 of the Anthropic Java SDK, released on 2026-10-21, added support for the new API version 2026-10-21, and that change was marked as breaking. Marek should test his services against 3.0.0 before merging.

His finance tooling has a reason to upgrade too. The same 3.0.0 release extended the list spend limits endpoint with a `workspace_id` filter and added the `usage_tier` scope type, so a report on one workspace's spend limits can filter by that workspace's ID.